**We've been told prompt caching is the big cost lever, but our agent sessions are only a few calls long and the savings look modest. Are we missing something?**

Modest savings are expected in short sessions. Caching pays off when tokens are read back from the cache on later requests, and a short session offers few such reads.

Anthropic saw this with Claude Haiku 5.5 on its internal set of 79 Claude Managed Agents tasks, where sessions had a median of 4 requests. The caching factor, meaning uncached token cost divided by cached cost with each session priced by itself, was only 1.7. Most input tokens arrived as tool results on the second or third request, so they were read from the cache just once or twice. A second run also gave 1.7.